Fallback models were configured, no error appeared, and yet the response is a refusal. One explanation on the Claude Messages API is the use of a message thread, the beta server-stored conversation enabled with `thread` and the `message-threads-2026-08-12` header. The API might pass over server-side fallback models silently on such a thread. The fix is to go without a thread: send the whole conversation in an ordinary request, and disable the thread in any tool runner that uses one. This behavior concerns threads on Claude Opus 5.6 or Claude Sonnet 5.6 that send `fallbacks`.